An account manager opens Claude on a Monday with two questions about the book of business he already owns: who seems ready to buy, and who has gone quiet.

With the Common Room plugin from the anthropics/knowledge-work-plugins repository, the prospect skill's Prospector usage guide maps such requests to an object type. It gives two examples: "Which of my accounts are showing buying signals?" and "Show accounts that haven't engaged in 90 days". For both, the likely object type is `Organization`, meaning an account already in the Common Room workspace. These records carry a full profile and signal history and support signal-based filters. The other type, `ProspectorCompany`, covers net-new companies and offers only firmographic and technographic filters. His two questions closely match the guide's examples, so `Organization` is the likely choice for each.